A contractor has joined a team making a museum audio-guide app. The configuration template has a blank line for a workspace, and he has been trying the Google Cloud project name there.

The app calls Claude Models on Google Cloud (Anthropic managed), where Anthropic operates the Claude API and a Google Cloud project supplies credentials and billing. The workspace ID is a separate value from the project ID. It starts with `wrkspc_`, which makes a wrong value easy to spot. It is shown in the Claude Console, under Settings > Workspaces.

The contractor has no Console access, so he must ask someone who does. His team lead opens Settings > Workspaces and sends him the ID, which he places in the variable that the beta SDK clients read:

```bash
export ANTHROPIC_GOOGLE_CLOUD_WORKSPACE_ID=wrkspc_...
```